**Q: I maintain an MCP SDK. If someone merges new conformance checks tomorrow, can our tier drop overnight?**

No. Under SEP-2484, the MCP proposal created 2026-03-27, SEP-1730 SDK tier assessments run against a pinned conformance release version, not the tip of the conformance repository. Checks added to a SEP's scenario after that SEP is `Final`, whether extra edge cases or coverage of previously excluded requirements, land on the repository's main branch. They affect tier percentages only when the next tiering assessment adopts a newer conformance release. You have a stable target between tiering waves, while the suite keeps evolving without causing surprise regressions in tier status.